**One Agent Skill from idea to retirement: an owner's log on Claude Platform**

This invented log follows an Agent Skill, a folder with `SKILL.md` instructions for Claude, through an enterprise lifecycle.

**Week 1.** We listed workflows that are repetitive, prone to error, or dependent on specialized knowledge, since those traits mark a Skill candidate. Each was mapped to an organizational role. Data validation, owned by finance, made the list.

**Week 4.** After the security review, testing began. We evaluated the Skill by itself first, then alongside the Skills already in use. Before approving it for production, we verified triggering accuracy, output quality, and that nothing in the active Skill set had regressed.

**Week 5.** We uploaded it through the Skills API, so it is now accessible across the workspace. The internal registry entry lists its purpose, its owner, and its version.

**Month 3.** Routine monitoring: we tracked usage patterns, collected feedback from finance users, and reran the evaluations. Reruns are periodic because workflows and models evolve, and drift or regressions can follow.

**Month 6.** Finance changed its process and evaluation scores fell. Either signal alone justifies an update. The first revision failed one query, so it wasn't promoted. A new version has to pass the full evaluation suite, and the second revision did.

**Month 11.** Finance retired the workflow, so we deprecated the Skill. We would have made the same decision if its evaluations had failed consistently or if its failures had persisted across updates.